Suppose a developer has two versions of the same prompt for Claude and wants to compare them. The developer may also want to check a prompt's results against the answers that were expected, or to look through the outputs for errors. All three tasks belong to prompt evaluation, the automated testing that yields objective metrics on a prompt's effectiveness.